**A poller that listens for only one kind of upload**

A cruise line's developer polls Claude Enterprise events and logs the classification of each uploaded itinerary. Chat uploads show up, but nothing that the shore-excursion team adds to its projects ever does, because the filter matches a single event type.

In the Compliance API's Activity Feed, three activities can carry Microsoft Purview sensitivity labels (in beta) in `purview_sensitivity_labels`, and the filter should match all of them:

```python
UPLOAD_ACTIVITIES = {
    "claude_file_uploaded",
    "claude_project_file_uploaded",
    "claude_project_document_uploaded",
}
```

The log will hold each label's `label_id`, a GUID, without a readable name. `label_name`, the label name stored in the file, isn't returned by the Activity Feed. Get file metadata and the `files` entries of Get chat messages can return it. Some Claude Enterprise organizations, such as those with zero data retention, get no labels at all.